**`gateway_api_format` set to `vertex`: extra keys**

Setting `gateway_api_format` to `vertex` tells the Claude Office add-in that its gateway is a pass-through to Google Vertex AI, and it brings two further requirements. The admin must also capture `gcp_project_id`, the organization's GCP project, and `gcp_region`, typically `us-east5`. Both are needed because they are path segments in the URL that the add-in constructs.